"If we start the older server and it doesn't like the data, have we wrecked it?" An engineer at a weather-alert startup is hesitating over that worry while an upgrade problem drags on.

For self-hosted Claude Managed Agents, a refusal is harmless. An old release that refuses the migrated database leaves it unchanged. When it isn't clear which rollback method applies, try a redeploy of the old release first. If it accepts the database, every record is kept. If it refuses, restoring the backup is still available, at the cost of everything written since the backup started.

The version being redeployed adds one risk. With 0.16.x or earlier, sessions that the new release served can fail or end after the rollback, and they can lose their `/workspace` files. The startup should weigh that before choosing such an old target.